Two IDs sit in the configuration of a library consortium's cataloguing service: one for an agent that cleans up bibliographic records, one for the environment it works in. Both were created during setup. What the developer lacks is the call that puts them to work together on tonight's batch.

In Claude Managed Agents, that call creates a session. The C# SDK exposes it as the beta method `client.Beta.Sessions.Create`, which links the new session to an existing agent through `Agent` and to an existing environment through `EnvironmentID`. Session types come from the `Anthropic.Models.Beta.Sessions` namespace.

```csharp
using Anthropic.Models.Beta.Sessions;

var session = await client.Beta.Sessions.Create(new()
{
    Agent = agent.ID,
    EnvironmentID = environment.ID,
});
```

Note the asymmetry in naming: the agent's property is `Agent`, while the environment's is `EnvironmentID`, yet both receive an ID. Agents are persistent, so later batches reuse the same stored agent ID.